**I assumed the Usage page in Claude was private to me. Is it? And does opening it affect my account somehow?**

The page shows only you, but the usage behind it isn't necessarily private. On a Claude Enterprise plan, Settings > Usage displays your own usage if you have a usage-based seat, and your organization's admins may see that usage as well, through analytics and spend reports. The exported spend report, for instance, has a row for each person's use of each model, including the user's email.

Looking at the page has no side effects. Your limits, your plan, and your billing all stay as they were, however often you check.